"Your Claude billing link has been removed," says the email that a car-dealership ad writer sends whenever its disconnect call succeeds. One dealer receives it although a mistyped ID meant that nothing was removed.

The status code is too weak a signal. The Claude Platform OAuth revocation endpoint, `https://auth.claude.com/v1/oauth/revoke`, which is part of a Beta Service, returns HTTP 200 with the IDs of the connections that the request ended:

```json
{
  "revoked_connection_ids": ["ocon_01HV9Z"]
}
```

The list can be empty. That happens when the token or ID is unknown or belongs to another app, when the connection has already ended, or when the request ended a token but no connection. The response doesn't identify the case. The app should send the email when the expected ID appears in `revoked_connection_ids`, and check an empty list against its own records.